Staff at a game studio need a playtest-feedback board this week. Nobody outside the company should get in, and the developer doesn't want to wait on an approval.

Sign in with Claude, a beta service, needs no review for an OAuth app that serves members of your Claude Console organization. On the app's **Settings** tab, under **Who can link**, select the organization and save. The status then reads **Active**. Here that word doesn't mean public access: members can sign in, and nobody else can.

One warning applies if the studio may later invite outside players. Opening the app to other people can stop members from signing in until Anthropic approves it, so schedule that switch for a time when staff can do without the board.